**Our law firm bills by matter number and runs a very long list of claude.ai projects on Claude Enterprise. Would project tags help, or are they overkill?**

They fit your case. Project tags, a beta feature of Claude Enterprise, are labels on claude.ai projects that reports use to group usage and cost. Four situations call for them:

- Claude spend has to be charged back to a code, such as a client-matter number or a cost center.
- You want a single total across a group of projects.
- Your codes live in another system and claude.ai should match it.
- There are more projects than you can tag by hand in claude.ai.

Billing by matter number is the first situation, and a long project list points to the last. The Admin API lets your own systems set the tags.